Brand-specific edits are the user's job when the Canva account is on the Pro or Teams tier. Claude's part comes before and after: it first builds a design shell with as much content as the API permits, and the export follows once the user returns the ID of the edited design. "Semi-manual" is the term for this split of work in canva-creator, a skill in Anthropic's small-business plugin.